# Worked example: adding litigation-legal after another claude-for-legal plugin

Suppose an in-house lawyer has already configured one of the other plugins in Anthropic's claude-for-legal repository, then installs litigation-legal and runs its setup skill, `/cold-start-interview`.

The earlier setup left a shared company profile at `~/.claude/plugins/config/claude-for-legal/company-profile.md`. The skill has Claude read that file and show a one-line check built on this pattern:

> "You're [name], [practice setting], at [company], [industry], operating in [jurisdictions]. Right? (Or say 'update' to change the shared profile.)"

The lawyer confirms. Under the skill's instructions, Claude does not ask again about practice setting, company name, industry, what the company sells, size, jurisdictions, regulators, risk appetite or escalation names, since those live in the shared file. Playbook positions, review framework, house style and supervision model are kept per plugin, so they are not carried in the shared profile.

Short of time, the lawyer picks the quick path. The skill limits that path to Part 0 (role, practice setting, integrations) and the path branch, and every other item in the written configuration is marked `[DEFAULT]`. The closing message reports that defaults were used for risk calibration, house style and case-theory scaffolding, and that output which feels off usually points to a default needing adjustment.

Later, a result reflects a default the lawyer would not have chosen. To fix one part of the configuration, the lawyer runs:

```
/litigation-legal:cold-start-interview --redo <section>
```

To replace the defaults by going through the whole interview, which can be done at any time, the command is:

```
/litigation-legal:cold-start-interview --full
```